**I'd assumed the Epilepsy Foundation's insistence on trusted material only applied to its public chatbot, and that internal work like grant writing was looser. Is that right?**

No, according to David-Alexandre Jost, the Foundation's Chief Technology and Innovations Officer. In a Q&A with Anthropic, he said that everything the Epilepsy Foundation has built with Claude starts from content and context it trusts, and he named both ends of the range: Sage, the Foundation's Claude-powered AI epilepsy assistant, and the way he personally writes a grant. The same starting point covers the public-facing assistant and his own drafting. Jost also argued that this footing pays off over time. As he put it, "Get that right, and the tools compound."